`sandbox.allowNestedUserNamespaces` is a Boolean setting in Claude Code that lets sandboxed commands on Linux and WSL2 create user namespaces. Chromium's own sandbox, Electron's own sandbox, a nested bubblewrap, and `unshare` all need that ability. The key defaults to `false`, which allows nothing extra and leaves the sandbox's default in place. It requires Claude Code v2.1.305 or later. Setting it to `true` loosens Bash sandboxing, to the point that code from a sandboxed command can end up running outside the sandbox.